**How California governments buy Claude at a discount**

A California city, county, other local government, or state entity can buy Anthropic's Claude through a statewide program and receive the applicable discounts. Whether a buyer is eligible is decided by the California Department of Technology (CDT), which also serves as the contract's administrator. The purchase runs through CDT's Statewide IT Shared Services (SITeS) program, and the agreement is identified as STP-GENAI-26-ANTHROPIC.